**Blocking messages from other desktop sessions**

*Can I stop one Claude Desktop Code session from receiving messages that Claude sends from my other desktop sessions? The receiver doesn't have cross-session messaging, if that matters.*

Yes. Claude Code checks every such message against the receiving session's inbound controls, even when that session lacks cross-session messaging, the separate feature for messaging your other Claude Code sessions. Set `crossSessionInbound` to `refuse` in the receiving session, and Claude Code drops these messages and reports the refusal to the Claude desktop app.

Versions differ here. Before v2.1.234, Claude Code dropped every such message sent to a receiving session without cross-session messaging, so lacking that feature blocked delivery on those older versions.